**Q: One Parameter Rule: what is it, and which parameter do I pick?**

The One Parameter Rule says to fix one meaningful constraint and let the others float. It is one of the key principles of the Parameter Fixation Strategy skill in Anthropic's bio-research plugin, where parameters are the choices that define a research project, such as system, question, tool or application. A companion principle holds that constraints engender creativity, because limitations focus resourcefulness.

On which one to pick, the skill says to match your strengths and fix the parameter in which you have an advantage. It also lists technique-application match as a principle, with the advice "Don't force tools into wrong problems."